Members of a coworking space ask a chat widget about room bookings and guest passes. The Python backend already holds the matching policy pages and needs answers that point back to them.

With Anthropic's Python SDK, each page becomes a `SearchResultBlockParam`, a search result that Claude can cite, and its text goes in `TextBlockParam` items. Both types come from `anthropic.types`. The results come first and the question follows, all in one user message and one Messages API call:

```python
from anthropic.types import TextBlockParam, SearchResultBlockParam

client = Anthropic()

response = client.messages.create(
    model="claude-opus-5-6",
    max_tokens=1024,
    messages=[
        {
            "role": "user",
            "content": [
                SearchResultBlockParam(
                    type="search_result",
                    source="https://docs.company.com/rooms",
                    title="Room Booking Policy",
                    content=[TextBlockParam(type="text", text="Rooms can be booked 14 days ahead.")],
                    citations={"enabled": True},
                ),
                SearchResultBlockParam(
                    type="search_result",
                    source="https://docs.company.com/guests",
                    title="Guest Pass Policy",
                    content=[TextBlockParam(type="text", text="Each member gets two guest passes a month.")],
                    citations={"enabled": True},
                ),
                TextBlockParam(type="text", text="How early can I book a room, and can I bring a guest?"),
            ],
        }
    ],
)
```

Citations are off by default, and every search result in the request needs the same setting.